`/tui default` and `/tui fullscreen` are the two choices once Claude Code has fallen back to the classic renderer after a failed start of fullscreen rendering, its research preview mode. In that state, `/tui default` saves the `tui` setting without relaunching, and the classic renderer stays. `/tui fullscreen` makes another attempt at fullscreen rendering. If the new fullscreen session doesn't finish starting either, the problem should be reported, through `/feedback` or an issue on the claude-code GitHub repo.